Video-viewing records point to VPPA, carrier data to CPNI, and DMV records to DPPA. Calls and SMS raise TCPA / Shaken-Stir, broker-dealers raise GLBA Reg S-P, and unfair or deceptive practices around sensitive data fall under §5 of the FTC Act. These six pairings are the additional federal sectoral regimes to check in a Data Processing Agreement, beyond GLBA, HIPAA, FERPA and COPPA. They appear in dpa-review, a skill in the privacy-legal plugin of Anthropic's claude-for-legal GitHub repository.